One small Python wrapper handles all history lookups for a ferry-booking assistant's saved notes, and it passes the store's ID as the first argument every time. That habit matches only one of the three calls it wraps.

The assistant runs on Claude Managed Agents with a memory store (beta), where each change to a memory is recorded as a memory version (`memver_...`). In the Python SDK, `list` works on the store's history, so the store ID comes first and `memory_id` is a filter. `retrieve` and `redact` work on one version, so the version ID comes first and the store is passed as the `memory_store_id` keyword:

```python
versions = client.beta.memory_stores.memory_versions.list(
    store.id, memory_id=mem.id
)
version_id = versions.data[1].id

version = client.beta.memory_stores.memory_versions.retrieve(
    version_id, memory_store_id=store.id
)
client.beta.memory_stores.memory_versions.redact(
    version_id, memory_store_id=store.id
)
```

`redact` also has a restriction: the current head version of a live memory cannot be redacted.